A program that runs Claude Code with `--output-format stream-json` may find that a failed startup leaves nothing but stderr text to go on. Claude Code v2.1.274 and later can write a result message for those failures, stating why it refused to start. To get that message, give the environment variable `CLAUDE_CODE_STARTUP_FAILURE_RESULTS` the value `1`, for example in the `env` block of `~/.claude/settings.json`:

```json
{
  "env": {
    "CLAUDE_CODE_STARTUP_FAILURE_RESULTS": "1"
  }
}
```